# The standing context cost of Claude Code skills

A skill in Claude Code is a `SKILL.md` file of instructions that Claude uses when relevant or that you invoke with `/skill-name`. The body of a skill loads only when the skill is used. The skill listing, which tells Claude what skills exist, behaves differently: each skill in it adds to your context on every turn. A skill that nobody has called therefore still takes up context in each exchange.

The `/skill-doctor` command makes that cost visible. For each of your skills it reports two things, what the skill costs in context and how often it gets used, and together they give you the basis for deciding what to turn off. The command needs Claude Code v2.1.252 or later.

Where the report appears depends on the kind of session:

| Session | Output |
| :- | :- |
| Interactive | Opens in the **Stats** tab of the `/plugin` manager |
| Non-interactive, with `-p` | Printed as text |

The report has a defined scope. It covers the skills in your session but leaves out bundled skills, such as `/debug` and `/code-review`, and it leaves out enterprise skills. Within that scope, it flags the skills in the listing that have never been invoked and tells you where each can be turned off. Plugins that you haven't used recently are listed as well.

Context cost sets the order of work. Take the skills for which the report names a place to turn them off, and deal first with the ones whose context cost is highest.